Statutes and regulations, and not only cases, are searchable through the connector that Descrybe Legal Engine offers in the Claude marketplace. As its listing describes it, the Descrybe Connector gives Claude legal research tools for working with U.S. primary law, and searching statutes and regulations is one of its abilities. The tool list includes `search_laws_and_rules`.